To learn how accurately a data agent answers, a user of Atlan's Analytics Agent plugin can have it tested against questions whose answers are already known, a list called an eval set. The run produces a score and an explanation for every wrong answer. A request to test or score accuracy is handled by the skill named `accuracy-check`.